Lucía runs a translation agency's automation. One agent session has already used $25 worth of work, and she tries to tighten its cap to $20 so that it spends nothing more. The request fails with the reason `budget_not_raised`.

She is calling Update Session, the beta Managed Agents endpoint of the Claude API (`POST /v1/sessions/{session_id}`), whose `budget` parameter is the session's enforced spend ceiling. Lowering the budget's `max_list_cost` to at or below the list cost that the session has already consumed is rejected, and a value equal to the consumed cost fails as well. The new ceiling has to be above it.

Amounts are in cents, so "500" is $5. The session object reports cost in `usage.list_cost`:

```json
"list_cost": {
  "amount": "2500",
  "currency": "USD"
}
```